**Decision guide: does this system need a full AI impact assessment?**

The `aia-generation` skill, part of the ai-governance-legal plugin in Anthropic's anthropics/claude-for-legal repository, settles this question in its Step 0.

*Start with the company's own trigger.* The criteria are recorded in the team's practice profile, a CLAUDE.md file.

*Then apply five checks, whatever the house trigger says:*

- Does the AI make or materially influence a decision affecting a person, such as employment, credit, access, pricing or content moderation?
- Does it process personal data about individuals?
- Is it customer-facing rather than purely internal?
- Does it use a third-party model, with the company as deployer?
- Is the use case in the elevated or high governance tier?

*If every answer is no and the house trigger is not met,* the skill has Claude reply: "Doesn't look like this needs a full impact assessment. Here's a one-paragraph record for the file explaining why — in case anyone asks later."

*Otherwise, pick a risk track.* Step 1 chooses the track, fast or full, before intake begins. Tier definitions and fast-track criteria come from the profile's `## Use case registry` and `## Governance tiers` sections, and no regime-specific framework is hardcoded. Claude is told to research the risk classification framework for each regime in the company's regulatory footprint.

*Be careful with internal tools.* The skill notes that many regimes distinguish by risk tier, affected population and decision consequentiality. It also states that most regimes treat employee data as personal data and employee monitoring as consequential, so an internal-only system should not be assumed out of scope.